**Q: We have lots of slow migration tools across our MCP servers, and honestly I'm tired of writing polling logic for each one. Was the tasks proposal meant for this?**

Yes. For code migration workflows, SEP-1686 (the Model Context Protocol Tasks proposal, created 2025-10-20) stated that it directly supported one common solution across many tools. Tool state is polled natively at the data layer, so a tool can be pushed to the background without blocking other work in the chat session, while polling and result retrieval stay deterministic.

A task is a durable state machine that wraps a request and is identified by a task ID. SEP-1686 records the experimental design shipped in the `2025-11-25` specification; the draft specification moves tasks into the `io.modelcontextprotocol/tasks` extension (SEP-2663).